`google-ads-budget-bidding` is a skill included in Google Ads Optimizer, the plugin that Automations.app lists in the Claude marketplace. It reviews budgets and bidding in Google Ads: budget pacing, impression share, bid strategies, target CPA (cost per action) or target ROAS (return on ad spend), and options for reallocation.